A travel planner's fare lookup depends on a partner service that sometimes times out. When it does, the exception escapes the C# event loop, the client crashes, and the agent is never told what went wrong.

With Claude Managed Agents (beta), catch the exception around your custom tool (a tool the client executes) and report the failure as the call's result. Send `BetaManagedAgentsUserCustomToolResultEventParams` with `IsError = true` and a description. The agent reads this text, so name the tool and include the reason.

```csharp
string text;
bool failed = false;
try { text = RunCustomTool(call.Name, call.Input); }
catch (Exception ex) { (text, failed) = ($"{call.Name} failed: {ex.Message}", true); }
await client.Beta.Sessions.Events.Send(session.ID, new()
{
    Events = [new BetaManagedAgentsUserCustomToolResultEventParams
    {
        CustomToolUseID = call.ID,
        Content = [new BetaManagedAgentsTextBlock { Text = string.IsNullOrEmpty(text) ? "(no output)" : text }],
        IsError = failed,
    }],
});
```

Here `call` is the `BetaManagedAgentsAgentCustomToolUseEvent`, and `RunCustomTool` is the function you wrote.